Late in the evening, in a dim kitchen, Oksana photographs her driver's license because Claude has asked her to confirm who she is. The attempt is rejected, and the high school chemistry teacher fears she has lost her only chance.

She has not. Identity verification on Claude gives a user multiple attempts within the verification flow. Most failures are resolved in one of two ways: retaking the photo in better lighting, or switching to a different government-issued photo ID.

Oksana's first move is to find a brighter spot and photograph the license again. She should also inspect the card itself, since it needs to be undamaged and clearly legible. If it is worn, her physical passport is an accepted alternative, provided it has not expired. Should she use up her attempts without success, she can contact Anthropic through its help form.